**If I leave the role out when creating a service account, what does it get? And what are the choices?**

It gets `developer`. On the Claude API's beta Create Service Account endpoint (`POST /v1/organizations/service_accounts`), the optional `organization_role` body parameter sets the account's org-level role and takes one of two values, `"admin"` or `"developer"`. To ask for the admin role, set it explicitly:

```json
{
  "name": "ci-deploy-bot",
  "organization_role": "admin"
}
```

Be aware that creating an `admin`-role service account may require an interactive credential (a user OAuth token or a Console session). Every call to this endpoint needs an OAuth access token with the `org:admin` scope, and Admin API keys are not accepted.